**Can I get an entry removed from our Access Transparency transparency log? Failing that, does it age out after 6 years?**

Neither happens. The transparency log endpoints (beta) are read-only, so you have no way to delete or amend an entry. Anthropic doesn't delete entries either, and the log has no expiry. Removing entries is precisely the change the log exists to detect, so it is kept even after your organization is deleted. Entry bundles store each event's leaf fields (the event fields committed to the log), and those fields last as long as the log does.

The 6-year figure belongs to the Activity Feed. Access Transparency events served there follow the feed's retention, under which activities are retained for 6 years.